The HubSpot integration for Claude, listed in the Claude marketplace, includes six tools that deal with HubSpot's schema and properties, meaning the structure of its data and the fields on its records:

- `discover_hubspot_schema`
- `get_properties`
- `search_properties`
- `manage_custom_properties`
- `manage_custom_pipelines`
- `manage_custom_object_types`

These sit alongside the integration's record, segment, communication, social media and marketing tools.